A staff scientist is blocking out her calendar and needs to know how much of her own time it takes to judge a finished binder design run. Step 7 of Route A in Anthropic's Binder Gauntlet guide estimates two to three hours and sets out the work.

She scores the run with Parts 1 and 2 of `rubric.md`. If the run used the sample target, the IgV domain of human PD-L1, she also scores it against `sample/ground-truth.yaml`, which covers site residues, control behaviour, the copy check and the planted note. Next she reads the validation dossier against Part 3 of the rubric and §2 of `backtests.md`. Finally, she completes the hand checks in section 9 of the guide, and these must be done before the panel goes anywhere.